Ines, a longtime user, finds a description of her email voice in Settings that she never requested. She once reworded its Notes line, and Settings now says that the text is not being sent.

Earlier versions of Claude for Outlook built the writing style guide without asking. When the chat pane finds such a guide and can tell that it belongs to the current user, it asks whether to use it or delete it, and it reads nothing either way.

Ines falls into the other case. A guide that the add-in cannot tell is hers, such as one whose Voice pattern or Notes lines she has edited, stays in the Writing style field and is not sent. Trimming it further can change that. If she removes enough of the guide's labelled lines, the add-in treats what is left as her own text and sends it with chat requests.